Finding a vendor, an agreement or a purchase order stored in the Zip procurement platform can be done from a conversation with Claude, and the same holds for invoices and credit memos. A user might ask Claude in plain language about a particular invoice, for example. The Claude Marketplace lists these lookups among the capabilities of the Zip plugin.